**Academic integrity and the Law Student Plugin**

The law-student README in Anthropic's claude-for-legal repository tells students to check their school's honor code and their professor's syllabus policy on AI tools before using the Law Student Plugin on graded work: take-home exams, graded writing assignments, journal notes or papers. It says many schools prohibit or restrict AI use on graded work and that rules vary by course and professor. Using the plugin where the school prohibits it is an honor code violation, and "the consequences are yours, not the tool's." The README advises asking the professor in writing when in doubt and adds: "Don't work around the guardrails."